When an AI agent decides at run time which Zoom tool to call, or when AI tools must interoperate across platforms, starting from raw REST calls is the wrong route. Dynamic tool discovery and agentic workflows are what MCP is optimized for, according to the `zoom-general` skill in the partner-built Zoom plugin for Claude (`anthropics/knowledge-work-plugins`). For AI-agent tool orchestration of this kind, that skill rules out forcing a REST-first route and sends the request to `zoom-mcp`.